**Different network rules for every job**

A price-comparison site runs an agent that checks one retailer per job. The developer wants each job limited to that retailer's hosts and started on an empty disk. Currently all jobs execute inside a single process and write to the same folder.

That current setup is the in-process option for self-hosted workers in Claude Managed Agents (beta): the worker that claims a session also runs its tool calls, in one shared working directory. The alternative is a sandbox per session, where a poller launches a fresh sandbox for each session it claims.

Sandbox per session is the option for stronger isolation: a fresh filesystem, resource limits, or per-session network controls. The price-comparison agent needs two of those three, so it fits. Both the `ant` CLI worker and the SDK workers (Python, TypeScript, Go) support it, which means isolation alone doesn't force a change of worker.